**Storing Zoom OAuth tokens safely**

*A reviewer told me Zoom tokens can't sit unencrypted in our table and that AES-256 is the floor. Is that accurate, or is he being strict?*

Your reviewer matches the guidance in the zoom-oauth skill, part of the partner-built Zoom plugin in the anthropics/knowledge-work-plugins repository. The skill says token storage must be encrypted and puts it bluntly: "NEVER store tokens in plain text". It sets AES-256 as the minimum. A table column holding raw Zoom tokens therefore falls short of that guidance and should be encrypted at rest. For a worked pattern, the skill points to the token encryption part of its User OAuth MySQL example, `examples/user-oauth-mysql.md#token-encryption`.